The operations console of a karaoke-booking app has a reply box beside each review case and a tab showing recent account activity. Its role can open a case, yet pressing Send is refused and the activity tab stays empty.

On Claude Platform on AWS, every route is authorized by an AWS IAM action in the `aws-external-anthropic` namespace, and these two features call routes that the case-reading action does not cover. Answering a case with `POST /v1/compliance/review/cases/{id}/respond` requires `RespondToAccountComplianceReviewCase`. Filling the tab with `GET /v1/compliance/activities` requires `ListComplianceActivities`. The developer adds both to the role's policy, or only the second for staff who should look without replying.

When checking the calls afterward in CloudTrail, the place to look is Management events, which cover control-plane operations. Both actions are classified that way, not as Data events.